**Does `output-300k-2026-03-24` work on older models too, or just the 5.x ones? We still have jobs on Claude Opus 4.7 and Claude Sonnet 4.6.**

Both of yours are covered. That beta header allows up to 300k output tokens on the Message Batches API, and nine models support it:

- **Opus:** Claude Opus 5.5, Claude Opus 5, Claude Opus 4.8, Claude Opus 4.7, Claude Opus 4.6
- **Sonnet:** Claude Sonnet 5.5, Claude Sonnet 5, Claude Sonnet 4.6
- **Haiku:** Claude Haiku 5.5

The higher limit applies to batch requests, so the jobs have to go through the Message Batches API with the header attached. Synchronous Messages API calls have their own limit, which on Claude Sonnet 5.5, for example, is 128K tokens.